**Q: If I just ask Claude to "QC this dataset" with the single-cell-rna-qc skill, it uses the all-in-one script rather than writing custom code, right?**

That's right. The single-cell-rna-qc skill in Anthropic's Bio-Research plugin offers two ways to run quality control on single-cell RNA-seq data. Approach 1 is a complete QC pipeline in `scripts/qc_analysis.py`. Approach 2 is a set of modular building blocks from `scripts/qc_core.py` and `scripts/qc_plotting.py`. The skill instructs Claude to use Approach 1 by default, and to depart from it only when the user has specific custom requirements or explicitly requests non-standard filtering logic.